**I'm building one dashboard with adoption charts and a spend tile from the Claude Enterprise Analytics API. Can everything share a single "last updated" label?**

A single label would be misleading, because the API has two freshness models. Engagement and adoption endpoints (user activity, summaries, projects, skills, connectors) typically run 1 day behind. Cost and usage endpoints move on a different clock: data typically shows up within 4 hours of the underlying usage, though it might take up to 24 hours. Your spend tile can therefore reflect usage from earlier today while the adoption charts stop at yesterday or the day before, so label them separately. For the date picker, set the lower bound to January 1, 2026. Data is available only for dates on or after that day.